`sshHostAllowlist` is a settings key for Claude Desktop SSH sessions (sessions that run Claude Code on a remote machine), and its effect depends on how users sign in. The admin steps for deploying SSH settings to users' computers are written for users who sign in to Desktop with a Claude account. With a third-party provider, SSH sessions are off by default, and setting `sshHostAllowlist` can turn them on. An admin in that setup should read the third-party SSH guide before deploying any settings key.